Same-day approval of loans that used to take weeks, fraud caught before it occurs, and millions of customers helped at once are three results that Anthropic attributes to AI agents in financial services. It credits them to financial services leaders such as Verisk and NBIM. The claim appears in Anthropic's financial services guide to building autonomous AI agents, which also includes stories from both organizations.